**We keep building posting schedules that look great on paper and fall apart by week two because nobody has time to make the content. Does the Social Posts Skills - Automations.app plugin plan around that?**

Production capacity is one of the inputs to its social-content-calendar skill. The plugin's listing in the Claude marketplace says the skill develops a realistic organic social editorial calendar based on three things: themes, production capacity and known goals. Alongside the calendar, it develops an approval workflow. A team that can produce only a limited number of posts would therefore have that limit treated as part of the basis for the plan.